**Q: I made a small change to `gateway.yaml` for our Claude apps gateway on ECS. I can just rebuild and push over the same image tag, right?**

A: No. The ECR repository created by the Terraform module in `examples/gateway/aws/terraform` of anthropics/claude-code enforces immutable tags. Because `gateway.yaml` is baked into the image, any edit to it means rebuilding the image under a new tag and bumping `image_tag` in `terraform.tfvars` to match.

The example's `setup.sh` script automates this by putting a hash of the config into the tag:

```
<version>-cfg<sha8-of-gateway.yaml>
```